Every message in a bicycle-repair chat takes two attempts: a 400 refusing a reasoning block, then a cleaned-up retry that succeeds. The Python service, on Claude Sonnet 5.5, never saves the cleanup.

The 400 comes from the Claude API's preserved-thinking check, which matches `thinking` blocks against the conversation before them. When it forces a strip-and-retry, the strip runs from the rejected block onward, a trailing run. If the history holds `role: "system"` messages or two same-role messages in a row, every thinking block goes instead.

```python
def must_strip_all(messages):
    roles = [m["role"] for m in messages]
    return "system" in roles or any(
        a == b for a, b in zip(roles, roles[1:]))
```

The service must also persist that the strip happened, so later requests send the same stripped history and not the refused blocks.